**Passing tracing settings to the Anthropic TypeScript client**

*I already have an OpenTelemetry provider object. Can I hand it straight to the Anthropic TypeScript client, and where does the content mode go?*

Both settings belong in the `openTelemetry` option of the client constructor. Pass your provider as `tracerProvider`. The content mode is one level deeper, as `contentMode` inside `traces`:

```typescript
import Anthropic from "@anthropic-ai/sdk";
import { ConsoleSpanExporter, SimpleSpanProcessor, TracerProvider } from "@opentelemetry/sdk-trace";

const provider = new TracerProvider({
  spanProcessors: [new SimpleSpanProcessor({ exporter: new ConsoleSpanExporter() })],
});

const client = new Anthropic({
  openTelemetry: { tracerProvider: provider, traces: { contentMode: "content" } },
});
```

Here the client gets an explicit tracer provider, one that prints spans to the console, and its content mode is set to `"content"`. Keep `tracerProvider` and `traces` as sibling keys under `openTelemetry`.